**Q: The Claude Sonnet 5.6 migration guide has a "Migrating from" selector, but Claude Sonnet 3.7 isn't an option. We also have one hosted agent. Which steps cover what?**

Select Claude Sonnet 4. The steps for that model (`claude-sonnet-4-20250514`) also apply to any earlier Sonnet model, Claude Sonnet 3.7 included. On that path to Claude Sonnet 5.6, thinking is always on, and thinking budgets, sampling parameters, prefill and forced tool use return errors.

Those steps are for Messages API code. If your hosted agent runs on Claude Managed Agents, it falls outside them: Claude Managed Agents has its own steps for moving an agent to a new model. Treat the Messages API code and the agent as two migrations, each with its own procedure.